**Tines**

Tines is a workflow orchestration and automation platform. Security and IT teams use it to build, run and monitor their most important workflows. Anthropic's customer case study lists Tines as a medium-sized software company located in Europe, with AWS as its partner. Tines uses Claude in Amazon Bedrock to help make complex automation accessible to non-technical users while maintaining enterprise-grade flexibility and security.